# Field by field: the Claude API request on either side of a model switch

With preserved thinking on the Claude API, earlier `thinking` blocks are replayed in later requests. Each block's `signature` records the model that produced it and the conversation before it. The API first runs a model check (can this model read the block?) and then a prefix check (is the earlier conversation unchanged?). The table covers each request part when a harness moves a conversation to another Claude model.

| Request part | At the switch |
|---|---|
| `model` | Changes. It is outside the conversation record, so changing it is not an edit. |
| `messages` | Identical for every model, thinking blocks included. The API omits blocks the current model cannot read, so the harness has nothing to filter. |
| Mid-conversation `role: "system"` messages | The one exception. A model that rejects them gets requests without them, with instructions and tools still in force placed in its top-level `system` and `tools`. The stored history keeps them, and a model that accepts them gets the full history again. |
| `system` and `tools` | Identical for any two models where one prefix-checks the other's blocks, even if each model's own version would be fixed. Any other model may have its own, unchanged across its turns. |
| `block_binding` and its beta header | Left in place. The object is accepted wherever the `thinking` type allows it, which means `adaptive` on every model that runs the check. |
| `thinking` | A configuration that each model in the route accepts. |

The last row has a recognizable failure. When the target model rejects the configuration, request validation returns a 400 whose text names the field. That error is not a binding failure, so `messages` stay as they are and the setting is what changes.